**Update Bundle Plugins: order of updates**

Update Bundle Plugins, the Claude API's beta method at `POST /v1/organizations/claude_tag/bundles/{bundle_id}/plugins`, settles two updates to the same Claude Tag Bundle in favor of the later one. Each request's `plugin_ids` value replaces the whole Plugin list, so after two updates the Bundle holds the list from whichever update came second, and the two lists are not combined.